ClassDojo, an education company that uses Claude in its products, sees Claude helping to break down language barriers through real-time translation and resources in families' native languages. Anthropic's case study of ClassDojo calls this a critical need, giving as its reason that one in five US families don't speak English at home.